To save an afternoon, a freelance front-end developer building a yoga studio's class page wants to skip writing a backend. His plan is to put the Zoom credentials in the page's JavaScript and create the join credential in the visitor's browser.

The Meeting SDK Signature Playbook, part of the partner-built Zoom plugin for Claude in anthropics/knowledge-work-plugins, rules this out in its first rule: "Generate signatures server-side only. Never ship the SDK Secret to the browser/app." The signature is what the Zoom Meeting SDK uses when someone joins or starts a meeting, and it is generated with the SDK Secret. A page that builds its own signature would have to carry that secret. He therefore needs server code that holds the SDK Secret and generates the signature. The same rule applies if the studio later ships an app instead of a web page.